**`Goal still active`**

`Goal still active` starts the notice Claude Code shows when it will retry an active `/goal` completion condition automatically. It follows failures that tend to clear on their own, such as an overloaded server or a dropped connection, and it displays the wait before the next attempt. Once three automatic retries have been made, the goal pauses instead. This behavior applies to interactive sessions on Claude Code v2.1.269 or later.